**How much of the prompt does fallback credit actually cover?**

*Newcomer here. I thought redeeming the token made caching free for the whole retry.*

Not the whole retry. Fallback credit, in beta behind the header `fallback-credit-2026-07-01`, credits only the part that the first model, the Claude model that refused, read from its cache. Whatever the first model didn't read from cache is outside the credit. That is why a retry can show `usage.fallback_credit.status` as `redeemed` and still be billed for a cache write. When you estimate savings, start from the refused request's cache reads rather than from its total prompt size. A status of `not_applied` is a different situation: there, `reason` names the check that failed.